Fixing one problem, rerunning, and meeting the next is wearing out a developer at a vineyard, whose harvest-notes assistant on Claude is getting an Amazon S3 bucket. Her Python script shows only the first complaint.

The full list is already in the response. In Enterprise Frontier Safeguards (in beta), a failed check on the Admin API request that activates External Storage, the registered bucket, returns a 400 error. On both Amazon S3 and Google Cloud Storage, `error.details.error_code` is `storage_verification_failed` and `error.details.failed_checks` holds the problems. On Amazon S3, each entry has `check`, `role` and `message`. With the parsed JSON in `body`:

```python
details = body["error"]["details"]
if details["error_code"] == "storage_verification_failed":
    for item in details["failed_checks"]:
        print(item["check"], item["role"], item["message"])
```

She fixes everything listed and calls activate again. The exception is the `already_registered` check, which has a fix of its own.